**Zoho Books plugin (Claude marketplace)**

The Zoho Books plugin is listed in the Claude marketplace on claude.com. Its listing describes it in one line: "Connect MCP to Zoho Books for automated billing and finance workflows." MCP stands for Model Context Protocol. The listing names 24 tools, covering invoices, expenses, estimates, purchase orders, sales orders, contacts, items, taxes, customer payments and users. It also tells users to use plugins only from developers they trust.